A workspace ID from the `anthropic-workspace-id` response header leads to a Claude API request's resources in the Claude Console, such as its sessions, files, message batches and skills. First look up the workspace's name on the Workspaces page at `platform.claude.com/settings/workspaces`. Then select that name in the workspace picker on a page such as Files, at `platform.claude.com/files`.